**Claude Code is terminal-only, isn't it? I use Neovim and a colleague uses JetBrains.**

That isn't what Anthropic says. Its Code Modernization Playbook states that solutions like Claude Code integrate with popular development environments, and it names three of them: Visual Studio Code, JetBrains IDEs and Neovim. Both your editor and your colleague's are on that list. The playbook raises this while discussing flexible deployment, one of the capabilities it recommends assessing in an agentic coding solution. There it says such tools must work in terminals, integrate with IDEs, or run as headless command-line tools for automation, and it offers Claude Code's editor integrations as an example of that flexibility.